# Worked example: testing an automated three-way match

Suppose a company's system blocks payment whenever the purchase order (PO), receipt and invoice do not match. A tester applies the SOX 404 guidance in the audit-support skill from Anthropic's finance plugin, which assists professionals but does not give audit or legal advice.

**Control type.** The block is an automated control, which the skill defines as one enforced by IT systems without human intervention. The same category includes approval workflows that cannot proceed without required approvals, duplicate payment detection, credit limit enforcement, system-enforced segregation of duties, input validation, automated reconciliation matching, and automated calculations of depreciation, amortization, interest and tax.

**Design.** The tester confirms that the system configuration enforces the match as intended.

**Case A: the configuration has not changed.** One test of operating effectiveness is typically sufficient for the period, supplemented by testing of change management IT general controls (ITGCs). ITGCs are controls over the IT environment that support the reliable functioning of application controls and automated processes, and the skill groups them into access controls, change management and IT operations.

**Case B: the system changed.** The tester re-tests the three-way match.

**Change management.** The skill has the tester verify that change management ITGCs are effective. Its list of those controls gives five things to look for:
- Requests for change were documented and approved before implementation.
- Testing took place in a non-production environment before promotion.
- Development and production environments were separate.
- Emergency change procedures were documented, with approval post-implementation.
- Changes were reviewed and validated after implementation.